**Keep-alive with nothing to bridge**

A keep-alive strategy refreshes the Claude API's 5-minute prompt cache only during pauses. In a session without pauses it sends no extra requests and therefore equals the plain 5-minute setting. Even so, Anthropic's triage measurements on Claude Sonnet 5.5 showed the two differing by as much as 23% within a single run. A gap of a few percent between cache strategies in those three-run averages is not a clear effect.